**Deep nesting and many required fields raise the risk of structured output errors**

Deep nesting combined with a large number of required fields makes a schema harder to satisfy when a Claude Agent SDK agent has to return validated JSON. If no valid output remains after multiple attempts, the run ends with the result subtype `error_max_structured_output_retries` rather than with data. The preventive practice, in TypeScript and Python alike, is to keep schemas focused: start from a simple structure and grow it only when more detail is needed.